**Having Claude Code start work when a build finishes**

To have Claude pick up work the moment something happens on a connected Model Context Protocol server, a build finishing for example, Claude Code v2.1.345 and later offers subscriptions through MCP events, a public beta feature that is subject to change. The convenience carries a risk. Claude may handle an incoming event while nobody is watching, using whatever permissions the user currently has, and the event's text could be a prompt injection written by someone else to steer Claude. For that reason, subscriptions should be limited to trusted servers.